# Cheat sheet: strings in a GitHub agent definition (Claude Managed Agents, Python)

```python
agent = client.beta.agents.create(
    name="GitHub Agent",
    model="claude-opus-5-6",
    mcp_servers=[{
        "type": "url",
        "name": "github",
        "url": "https://api.githubcopilot.com/mcp/",
    }],
    tools=[
        {
            "type": "agent_toolset_20260401",
            "default_config": {"enabled": True, "permission_policy": {"type": "auto"}},
            "configs": [
                {"name": "web_fetch", "enabled": False},
                {"name": "web_search", "enabled": False},
            ],
        },
        {"type": "mcp_toolset", "mcp_server_name": "github"},
    ],
)
```

| String | Place | Role |
|---|---|---|
| `claude-opus-5-6` | `model` | The model this example agent runs |
| `https://api.githubcopilot.com/mcp/` | `mcp_servers` | Address of the GitHub MCP server, declared with type `url` |
| `github` | Server `name` and `mcp_server_name` | Links the toolset to the server, so the two values match |
| `agent_toolset_20260401` | `tools` | The agent toolset, enabled by default with permission policy `auto` |
| `web_fetch`, `web_search` | `configs` | The two tools switched off individually |
| `mcp_toolset` | `tools` | Brings in the server's tools |

The two `tools` entries serve different stages of a pull request. After the agent edits files in a repository mounted as a `github_repository` session resource, it pushes its branch with `bash`. A git proxy authenticates that push using the resource's `authorization_token`. The agent then calls the MCP tool `create_pull_request`, which authenticates with a different secret: the GitHub MCP OAuth credential stored in a vault.

Neither secret appears in the listing, because both are attached to the session. When renaming the server, for instance to `gh`, change `mcp_server_name` to the same value.